A crossword-construction site lets setters pick a model from a dropdown, and its developer wants clue preferences remembered whichever one they choose. Does the feature need hiding for some of the options?

The memory tool is an Anthropic-provided tool with stable status, and it works with all Claude 4 and later models. Among the supported model IDs are `claude-opus-5-6`, `claude-sonnet-5-6`, `claude-haiku-5-5`, `claude-fable-5-2`, `claude-mythos-5-2`, `claude-haiku-4-5-20251001` and `claude-opus-4-5-20251101`. A dropdown made from these needs no special cases.

The entry added to `tools` is the whole configuration:

```json
{"type": "memory_20250818", "name": "memory"}
```

The `name` has to be `memory`, no input schema is defined because Anthropic provides the tool, and the tool itself requires no beta header. The site still supplies the handler that runs Claude's file requests against its own storage.